**Can Pulpit AI help with the sermon itself, or does it only repackage what was preached?**

It can help with the sermon too. Among the Claude-based features listed in Anthropic's Pulpit AI case study is one called improved sermons, through which pastors can get AI-powered feedback on their sermons. The case study gives two examples of the suggestions involved: clearer introductions and future ideas. This feedback sits alongside Pulpit AI's content features, such as selecting video clips and turning one sermon into devotionals, social media posts, e-books and discipleship materials.